**Q: Is Opus 5.5 usable for a low-latency product, or is it too slow?**

It depended on fast mode in the Claude Cookbook's latency optimization guide (November 2, 2026). Fast mode, which speeds up output, was much faster on Opus 5.5 but twice the price. Because of that tradeoff, the guide put it among the levers that needed testing and ran Opus 5.5 with fast mode at every effort level in the final test. Opus 5.5 at standard speed was left out of that test as too slow for either example product: a phone line judged on p90 time to first token, and a chat agent judged on p50 time to last token. Latency changes with service conditions, so results may not replicate from run to run.